**What an unmatched `mcp_tool_use` or `server_tool_use` block means**

`mcp_tool_use` blocks record MCP connector calls, and `server_tool_use` blocks record server tool calls, in Claude Messages API responses. Either kind can arrive without a result, which shows when no later block in that response uses the call's `id` as its `tool_use_id`. The API runs the call once the application sends its next request. When the conversation also uses async tools, where a slow custom tool gets a `"running"` result first and its outcome later, the response's `stop_reason` decides what that next request should contain.